`kind: "unclassified"` is the `SDKMessageOrigin` value in the TypeScript Agent SDK for a message marked as not coming from the user. An `SDKUserMessage` that an application sends with `isSynthetic: true` is an example. This kind requires Claude Code v2.1.223 or later. It has no fields other than `kind`:

```typescript
{ kind: "unclassified" }
```